Department groups alone can't express a boundary where a regulated function needs a stricter control than its parent department, most often on connectors, governance or visibility. One answer in Claude Enterprise is to sort members into a few cross-department groups by sensitivity of work and attach controls to those. Everyday controls that differ by department are then left without a matching group. This pattern is called tier by risk.